**Q: What does the math-olympiad plugin give its solvers to try when they get stuck on a problem?**

A: It gives them a reference file called `solver_heuristics.md`, titled "Solver Heuristics (Pólya + Olympiad Practice)". The file belongs to the math-olympiad plugin in Anthropic's claude-plugins-official GitHub repository, a competition math solver with adversarial verification, and sits at `plugins/math-olympiad/skills/math-olympiad/references/solver_heuristics.md`. Its intended readers are the solver subagents, and its opening describes the contents as "the moves to try when the direct approach stalls." It covers Pólya's core moves, olympiad-specific moves, geometry techniques, a trap with recurrences, advice for answers involving √n or log n, and checks to run after a proof is found.